**Q: How does Claude catch broken formulas before delivering a spreadsheet built with Anthropic's dcf-model skill?**

The dcf-model skill in Anthropic's financial-services GitHub repository tells Claude to recalculate the discounted cash flow (DCF) workbook with a script before delivery:

```
python recalc.py model.xlsx 30
```

Claude then reads the `status` value in the output. If `status` is `"errors_found"`, Claude checks `error_summary`, reads TROUBLESHOOTING.md for debugging guidance, fixes the errors and re-runs the script. That loop repeats until `status` is `"success"`, which means zero formula errors. This step applies to a standalone .xlsx file generated with Python/openpyxl. When running inside Excel through Office JS, the skill says no separate recalculation step is needed because Excel calculates natively.